# How to remove Claude Code completely from Windows

A full removal covers the program, the other Anthropic software that shares its configuration directory, and the configuration files. The order matters for the last two.

**1. Uninstall the program.** Use the method that matches the installation.

For WinGet:

```powershell
winget uninstall Anthropic.ClaudeCode
```

For a global npm package:

```bash
npm uninstall -g @anthropic-ai/claude-code
```

For a native installation, delete the executable and version files in PowerShell:

```powershell
Remove-Item -Path "$env:USERPROFILE\.local\bin\claude.exe" -Force
Remove-Item -Path "$env:USERPROFILE\.local\share\claude" -Recurse -Force
```

To remove the `PATH` entry that the native installer added, open **System Properties > Environment Variables**, edit the user `Path` variable, and delete any entry that ends in `.local\share\claude\bin`.

**2. Uninstall the VS Code extension, the JetBrains plugin, and the Desktop app.** All three write to `~/.claude/`. If one remains, it rebuilds that directory the next time it runs, so they must be gone before step 3.

**3. Delete settings and cached data.**

> **Warning:** This step erases all of your settings, allowed tools, MCP server configurations, and session history.

User-level settings and state come out with these two commands:

```powershell
Remove-Item -Path "$env:USERPROFILE\.claude" -Recurse -Force
Remove-Item -Path "$env:USERPROFILE\.claude.json" -Force
```

Project-specific settings live in each project, so run the next pair from the project directory:

```powershell
Remove-Item -Path ".claude" -Recurse -Force
Remove-Item -Path ".mcp.json" -Force
```